**Standing instructions for Anthropic's on-call Claude**

The standing instructions for the Claude Tag on-call agent on Anthropic's CI team are markdown files written as skills and committed to a GitHub repository. Stored this way, they can be iterated on by multiple teammates, and changes are managed just like code. Sachin Malhotra's August 18, 2026 article says they include routing instructions, policies and a log of lessons learned, which forms part of a self-improvement loop.